Within 24 hours, a serious adverse event (SAE) must be reported to the sponsor, and the institutional review board (IRB) is told according to its own timeline. The person who reports it also manages informed consent, IRB submissions, participant safety and adverse events; answers for data accuracy and study supplies; supervises and trains staff; reports protocol deviations; and stays available for FDA inspections. Running the study per protocol under 21 CFR 50, 56, 312/812 and ICH-GCP completes the role, which Anthropic's clinical-trial-protocol skill defines in Section 10.5 as the Principal Investigator's.